**Q: My issuer is `https://auth.example.com/tenant1`. For my MCP server's metadata URL, I just stick `/.well-known/oauth-authorization-server` on the end, right?**

Not for RFC 8414 metadata. When the issuer identifier of your authorization server (the service that issues access tokens) contains a path, the RFC 8414 well-known segment comes before that path. OpenID Connect usually does it the other way and appends its segment after the path. For the issuer `https://auth.example.com/tenant1`, the two addresses are:

- RFC 8414: `https://auth.example.com/.well-known/oauth-authorization-server/tenant1`
- OpenID Connect, usually: `https://auth.example.com/tenant1/.well-known/openid-configuration`

In the Model Context Protocol (MCP) authorization example servers for protocol version 2026-07-28, use the one your authorization server serves as the metadata address. That setting is `METADATA_URL` in TypeScript and Python, and `metadataUrl` in C#.